**README excerpt: configuring the ticket-tagging service**

This service calls the Claude API through the Anthropic C# SDK. It constructs the SDK's client with `AnthropicClient client = new();`, so the client takes its configuration from the environment variables below.

| Variable | Client property | What it holds | Default |
| --- | --- | --- | --- |
| `ANTHROPIC_API_KEY` | `ApiKey` | A Developer API key | None |
| `ANTHROPIC_AUTH_TOKEN` | `AuthToken` | An access token | None |
| `ANTHROPIC_BASE_URL` | `BaseUrl` | The base URL for requests | `"https://api.anthropic.com"` |

**Choosing a credential variable.** Use `ANTHROPIC_API_KEY` if you were given a Developer API key. Use `ANTHROPIC_AUTH_TOKEN` if you hold an access token, for instance one that Workload Identity Federation issued. Neither has a built-in value, and neither is mandatory when the client can find a credential from a CLI sign-in or from federation.

**Leaving the URL alone.** Most deployments of this service don't define `ANTHROPIC_BASE_URL`. With neither that variable nor the `BaseUrl` property set, requests go to `https://api.anthropic.com`.

**Configuring in code.** Environment variables are one approach. The SDK also lets you assign options manually as properties when you create the client:

```csharp
using Anthropic;

AnthropicClient client = new() { ApiKey = "my-anthropic-api-key" };
```

The two approaches can be combined. A local test harness, for example, could assign `ApiKey` in code and let `ANTHROPIC_BASE_URL` supply the address, or assign `BaseUrl` in code and read the key from the environment.